**Getting usage rows in chronological order**

To read token usage as a timeline, oldest bucket first, a request to the Claude API's beta Get Token Usage By Dimension endpoint (`GET /v1/organizations/analytics/usage`) sets a `time_bucket_width`, sets `order=asc`, and uses `order_by=time`. Leaving `order` at its default reverses the timeline so that the newest bucket leads. Rows that share a bucket are listed by `total_tokens` from highest to lowest. If `time_bucket_width` is missing, no time sorting happens and `order_by=time` behaves like `order_by=total_tokens`.

```
GET /v1/organizations/analytics/usage?starting_at=2026-04-01T00:00:00Z&ending_at=2026-04-02T00:00:00Z&time_bucket_width=1h&order_by=time&order=asc
```